An intern on a news site's growth team has two small problems in her first week. She wants her own standard settings for the team's testing platform, with a way to wipe them later, and she has a how-to question that the manual probably answers.

The team uses GrowthBook, an open source feature flagging and experimentation platform, and the GrowthBook MCP Server, the Growthbook plugin in the Claude marketplace, has tools that match both needs. Three deal with defaults: `get_defaults`, `set_user_defaults` and `clear_user_defaults`, whose names cover getting defaults and setting or clearing a user's defaults. A fourth tool, `search_growthbook_docs`, searches the GrowthBook documentation.

For her how-to question she can follow an example request that the plugin provides and ask Claude: "Search the GrowthBook docs for how to set up a fact metric".